**`auto` denials are final**

`auto`, the Claude Managed Agents (beta) permission policy in which the server evaluates each tool call, can end in a denial that your client cannot override. The denied call's event shows `"evaluated_permission": "deny"`. Confirmations are accepted only for calls whose outcome is `ask`, so a `user.tool_confirmation` aimed at the denied call is rejected with a 400 error, whatever its `result` says.